`claude_artifact_type_default_updated` is a Claude Compliance API activity type recording that an organization's default artifact for an artifact type was set or cleared. The organization's default design system is one example of such a default. Neither artifact named in the activity is itself modified. To list only these activities, filter the feed:

```
GET /v1/compliance/activities?activity_types[]=claude_artifact_type_default_updated
```